**Got a 503 writing an RBAC Group's Claude Code settings. Did it go through? OK to retry?**

My deploy job treats a 503 as "nothing happened" and stops. I'm nervous about resending in case it does damage.

**Answer:** Your job's assumption is unsafe, but resending isn't. When `POST /v1/organizations/claude_code/managed_settings/rbac_groups/{rbac_group_id}` answers with `503`, the write may have been applied despite the error, so don't conclude that the group still has its old settings. Retrying the same write is safe, so have the job send the request again. The endpoint is in the Claude Code Managed Settings API, which is in beta, restricted to Claude Enterprise organizations, and needs `anthropic-beta: ce-claude-code-managed-settings-2026-10-06` on the retry as on every request.